# Design Note: A Hill-Climb Whose Goal Is Lower Cost

**Context.** This note covers an eval hill-climb (`/claude-api hillclimb`) in which cutting the cost of a Claude-powered app is the objective itself. That differs from a climb that raises quality and merely has a spending ceiling. Quality becomes a guardrail: a metric that must hold within noise of baseline.

**Scope.** For cost goals, as for latency goals, the largest gains usually come from which model is used and from API parameters such as `effort`, `max_tokens` and caching. The plan must say explicitly whether each may be changed.

**Search order.** A cost climb works through its levers in this sequence:

1. Caching health
2. Prompt audit
3. A model × effort staircase walk
4. A prompt climb on the frozen model
5. A down-left re-probe
6. A registered joint confirm

Adoption is governed by pre-registered gates, which are fixed ahead of seeing the results, and the climb has stopping rules specific to cost.

**Constraints.** The off-limits list applies in full. Even under a mandate of "whatever reduces cost," the owner is asked what must remain untouched, and almost always something qualifies, for example a tone requirement or a contractually required tool. Those items stay through the prompt audit and the prompt climb, whatever removing them might save.

**Diagnosis model.** The model that reads transcripts and suggests edits is chosen independently of the model being tested. A stronger model can do that analysis while the climb searches for a cheaper configuration of the app.